**Roots in the MCP Inspector CLI**

Roots reach an MCP Inspector CLI run durably in just one way, through the config file. The CLI has no roots flag and no `roots/set` method. Whatever roots the file configures for a server are advertised at connect, so a server that calls `roots/list` receives them. `@modelcontextprotocol/server-filesystem` is one such server, and it makes that call to learn its allowed directories.

```bash
mcp-inspector --cli --config ./mcp.json --server myserver --method tools/list
```